**Q: I want to log how long each tool call takes in Claude Code. Do hooks get timing data, and does it count the time I spend approving a prompt?**

Hooks do receive timing, and approval time is left out. Claude Code 2.1.119 (April 23, 2026) added a `duration_ms` field to the inputs of two hooks, `PostToolUse` and `PostToolUseFailure`, so you get a figure for failed tool calls too.

The value is the tool's execution time. It excludes two things: time spent on permission prompts and time spent in PreToolUse hooks. A call that sat waiting for your approval therefore won't look slow in `duration_ms`, and the field isn't a measure of the total wait around a tool call.